**A teammate says prompts written for Claude Opus 5.5 carry over to Claude Opus 5.6 untouched. True?**

Your teammate may be thinking of the thinking and tool choice settings, which do carry over from Claude Opus 5.5. Prompts are handled differently: reviewing them is a step in every migration of Messages API code to Claude Opus 5.6, and Claude Opus 5.5 isn't exempt. Anthropic's page "Prompting Claude Opus 5.6" covers what to change in them.

Mind the timing if the review leads you to edit `system` (`system_` in the Ruby SDK, `System` in C# and Go). Apply that change in new conversations. To apply it in a conversation that is already running, you might need to drop the failing blocks.